**From cause to error type in a workflow run**

A Claude Managed Agents (beta) workflow, the program an agent writes to run many agents, may go over the limit on agents it starts; its run then ends with `thread_limit_error`. Running out of lifetime yields `timeout_error`. Going over one of the server's other workflow limits, or the server being unable to continue, yields `unknown_error`. Faulty code, a broken rule that isn't a limit, or a failed or uncreated thread that the workflow lets end the run all yield `program_error`.